**Q: I've run operations at funds for years and seen plenty of AI pilots. My impression is that the leading firms have stopped treating AI as a side experiment and are changing how they actually run. Does Anthropic see it that way?**

That matches the view in Anthropic's guide "The AI investment firm." It says the firms furthest along on the AI adoption curve have moved past piloting AI at the edges of their processes and are rebuilding their operating model. The guide spells out what it means by operating model in three parts: how the work is divided, who does it, and how it is controlled. The claim is about the most advanced adopters, not about every investment firm.